# Design note: sharing one CMEK key across workspaces on Claude Platform on AWS

**Context.** Our customer-managed encryption key (CMEK), an AWS KMS key, is attached to workspace A on Claude Platform on AWS. Workspace B will use it next.

**Baseline.** All organizations share the service principal `aws-external-anthropic.amazonaws.com`. Its two policy statements, one for crypto actions and one for `kms:DescribeKey`, both keep `aws:SourceArn`, which limits access to workspaces in our AWS account. We add no `aws:SourceAccount`, since Anthropic's calls send only the source ARN, and no IP-based restrictions.

**Options.**

1. Delete the `StringEquals` entry on `kms:EncryptionContext:anthropic:compartment_uuid` and keep the `ArnLike` entry on `aws:SourceArn`. All workspaces in the account can then use the key.
2. List both compartment IDs in `StringEquals`, which limits encryption and decryption to A and B. Each ID is the `compartment_id` from the Get Workspace endpoint, also shown as **Compartment ID** under **Encryption key** on the Claude Console's Data retention page.
3. Replace the `aws:SourceArn` value with full workspace ARNs in both statements, which limits every call, `kms:DescribeKey` included.

**Decision.** We chose option 3 and omit `StringEquals`, which is optional there. Both statements get:

```json
"ArnLike": {
  "aws:SourceArn": [
    "arn:aws:aws-external-anthropic:<REGION>:<AWS_ACCOUNT_ID>:workspace/<WORKSPACE_ID_A>",
    "arn:aws:aws-external-anthropic:<REGION>:<AWS_ACCOUNT_ID>:workspace/<WORKSPACE_ID_B>"
  ]
}
```

**Editing rules.** The final segment of each ARN is a workspace ID starting with `wrkspc_`, never a compartment ID. Workspace A stays in both arrays, because each list must cover every workspace already attached to the key.